**I told Claude the job had started, but my follow-up result is rejected**

*My first `tool_result` said "Job started, results coming." When the job finished I sent a second result with the same ID, and the Messages API returned "unexpected `tool_use_id` found in `tool_result` blocks". The call is right there in `messages`!*

The wording of `content` doesn't make a call async. A result without `status` is final, so your call ended with the first result and the second has no async call to attach to. Drop that late result. A later tool call can return its output.

To send several results with async tools, make the first one a running result:

```json
{
  "type": "tool_result",
  "tool_use_id": "<id of the call>",
  "status": "running",
  "content": "Job started."
}
```